**Q: I'm new to this. How does Claude decide whether a lead on my list is a good fit when it uses the Common Room prospect skill?**

In List Mode, which qualifies a list you paste or attach, Claude compares each row with either your own criteria or the ICP (ideal customer profile) from the company context, meaning what your company sells and who it sells to. Every row gets one of four ratings: Strong, Possible, Poor or Unknown. The skill also has Claude name the one or two fields that decided the rating, and it rules out scoring a row from a company name alone.